Logged in to a bare server with only a shell, Owen, a freelance sysadmin, has to replace a client's tunnel credential. He does not want to install libraries for a single request.

curl is enough to call the Rotate Tunnel Token endpoint of the Claude API's Tunnels API. With `TUNNEL_ID` set to the tunnel's `tnl_...` ID and `ANTHROPIC_API_KEY` set to his key, he runs:

```bash
curl https://api.anthropic.com/v1/tunnels/$TUNNEL_ID/rotate_token \
    -H 'Content-Type: application/json' \
    -H 'anthropic-version: 2026-10-21' \
    -H 'anthropic-beta: mcp-tunnels-2026-06-22' \
    -H "Authorization: Bearer $ANTHROPIC_API_KEY" \
    -d '{}'
```

The reply holds a fresh connector token. The old token becomes invalid for new connections, established connections are not severed, and a restarted connector must use the new value. The `anthropic-beta` header is required because the Tunnels API is in research preview; it may change without a deprecation period.